**Worked example: coloring a shop's numbers with growth-pulse defaults**

The figures below describe a hypothetical shop. The cutoffs are the defaults in the thresholds file of the growth-pulse skill, from Anthropic's small-business plugin.

**Revenue is up 2% on the prior period: green.** Flat or growing qualifies. A drop of 0% to 10% would be yellow, and a drop beyond 10% would be red.

**Revenue is up 4% on the same period last year: yellow.** The yellow band runs from down 5% to up 10%. Green needs growth of 10% or more, and red means down more than 5%.

**One channel brings in 85% of revenue: red.** Anything above 80% is a fragility flag even when the trend is up, as it is here. Yellow covers 60% to 80%, and green means no channel exceeds 60%.

**The top product earns 35% of revenue: yellow.** That band is 30% to 50%, with green under 30%. Above 50% the status would be red, and Claude would be expected to name the product, since the whole trend would really be that one product.

**Reviews average 4.4 over the trailing 90 days: green.** The line is 4.3, with yellow at 3.8 to 4.3 and red below 3.8. The score has slipped 0.2, so the trend is yellow (down up to 0.3). A larger fall is red, and flat or improving is green.

**Disputes and chargebacks are 0.7% of transactions: yellow.** Green is under 0.5%, yellow is 0.5% to 1%, and red is above 1%.

**Repeat purchase rate is down 12% on the prior period: red.** Red starts beyond a 10% fall, green is flat or improving, and no yellow level is defined.